Effort set at the top level of a Claude Messages API request shapes the rendered prompt. As a result, altering that setting while a conversation is under way can invalidate the prompt cache, either entirely or in part. An app that changes top-level effort between turns should confirm afterward that `cache_read_input_tokens` is still nonzero in responses. A separate per-message form of effort keeps the cache on the models and `thinking` settings that accept it.